A platform administrator named Hyun-woo checks every Model Context Protocol (MCP) server listing before his company publishes it. One draft names an authentication header for a hosted server and describes it, but says nothing about whether the header is mandatory or whether its value is sensitive.

For remote servers, the MCP Registry (in preview, so breaking changes may occur) lets a header object in `server.json` carry two flags for this. Header objects live in the `headers` array of a `remotes` entry, which tells MCP clients which HTTP headers to send. The Registry's sample `X-API-Key` authentication header sets both flags to true:

```json
{
  "name": "X-API-Key",
  "description": "API key for authentication",
  "isRequired": true,
  "isSecret": true
}
```

Hyun-woo asks the author to follow that pattern by adding `"isRequired": true` and `"isSecret": true` together, so the key is marked as required and as secret.